Two sessions are on a product manager's mind at a fitness-coaching app. One, from 12 days ago, produced a strange workout plan. The other, from about seven weeks ago, did something similar. The team is now enabling automated session reviews on its self-hosted Claude Managed Agents server, and he asks whether the opening pass will reach both.

The feature is risk detection, and its first check has a lookback window of 28 days: it reviews sessions from the last 28 days. The 12-day-old session falls inside that window. The seven-week-old session falls outside it, so the first check doesn't cover it, and someone on the team would need to read that one by hand. Once the first check is done, a daily check takes over and reviews new and changed sessions since the last check.